**Restricted compliance configurations and the Claude Tag API**

A restricted compliance configuration, of which zero data retention is one example, narrows what a Claude Enterprise organization can do with the Claude Tag API, the beta API for managing Claude's settings in Slack channels and workspaces. Such an organization is limited to two HTTP methods: `GET` and `DELETE`. Requests that use any other method are not available to it.